# Code review: scoping skills in a TypeScript Claude Agent SDK service

The pull request defines two option sets for `query()`:

```typescript
// Internal tooling: every skill
const internalOptions = { skills: ["*"] };

// Document bot: "blocks every other skill"
const botOptions = {
  skills: ["pdf", "docx"],
  allowedTools: ["Read", "Write", "Bash"]
};
```

**Comment 1, on `["*"]`.** The `skills` list takes exact skill names and nothing else. When an entry can't work as an exact name, `query()` rejects the whole list before the session begins. Write `skills: "all"` to let Claude invoke every discovered skill.

**Comment 2, on "blocks every other skill".** The code comment claims too much. With this list the model doesn't see the other skills, and the Skill tool rejects them. Their files remain on disk, though, and Read and Bash can open them. Subagents are not restricted by the list either.

**Comment 3, on user input.** The bot passes user text straight in as the prompt. A prompt that starts with `/security-check` runs that skill if it is user-invocable, even though the list leaves it out, because dispatch by `/<name>` doesn't consult the `skills` option. A user-invocable skill's name becomes a command automatically. By default both the user and Claude can invoke any skill, and the place to restrict either path is the skill's frontmatter.

**Comment 4, on the planned test.** The description proposes asserting that the `skills` array in the `init` system message equals `["pdf", "docx"]`. That assertion is wrong. The array reports user-invocable skills defined with a `description` or `when_to_use` field plus the skills bundled with Claude Code, and it is the same whatever your `skills` list contains. Use it only to confirm that skills loaded.